Grace manages a research lab's file archive and wants an agent to reorganize years of experiment folders. Before anything moves, she would like to see what it intends to do, so she has been typing "please don't touch anything yet" at the top of each request.

Plan mode in the Claude Agent SDK is made for this. It instructs the agent to produce a detailed execution plan without performing any actions. The agent analyzes the requirements, proposes solutions and outlines the steps, but it doesn't modify files, execute commands or make changes. Grace turns it on with `permission_mode="plan"`.

One caveat applies to scripted use: as of the Claude Cookbook notebook published September 12, 2025, the agent tried to call `ExitPlanMode()`, a tool relevant only in interactive mode. A follow-up query with `continue_conversation=True` let it execute the plan in context.